Personal connectors in Claude Tag require nothing to install. A user asks @Claude in a Slack channel for something only they can reach. When the request needs one of the connectors linked to that user's Claude account, Claude asks the user the first time and then uses the connector in the thread. Anthropic described this flow when it announced the feature on September 24, 2026.